HR teams apply the same policies to many different people, and much of the written work has to be consistent from one person to the next. An onboarding plan, a policy update, or a leadership readout built from the team's template is the sort of task that can go to Claude after it has access to the HR tools and files. A manager can help finish the draft, and a repeated request can become a skill the team reruns. Judgments about individuals are not handed over: the HR team decides, and Claude prepares the material.